Whether a Claude Managed Agent gets web access depends on its stated job. If the description calls for the web, access is warranted. If the job is broad or open-ended, breadth alone is no reason to grant it, and the tools stay disabled. The switch in question is `enabled` on the `web_fetch` and `web_search` tool configs, which in the PHP SDK are `BetaManagedAgentsWebFetchToolConfigParams` and `BetaManagedAgentsWebSearchToolConfigParams`.